# How to rotate a tunnel's CA certificate with Terraform

These steps apply to `anthropic_beta_tunnel_certificate`, a resource in the Anthropic Terraform provider (public beta) that attaches a CA (certificate authority) certificate to a tunnel.

**1. Prepare the new certificate.** The value for `ca_certificate_pem` has to be a PEM-encoded X.509 CA certificate no larger than 8KB. It must hold exactly one certificate, with no private-key material.

**2. Expect a replacement.** Pointing `ca_certificate_pem` at a different certificate does not edit the resource. Terraform destroys it and re-creates it.

**3. Set the order of operations.** MCP traffic is refused by a tunnel that has no certificate. To swap a tunnel's only certificate without a gap, add this lifecycle block, which makes Terraform register the new certificate first and archive the old one afterwards:

```terraform
resource "anthropic_beta_tunnel_certificate" "example_beta_tunnel_certificate" {
  tunnel_id          = anthropic_beta_tunnel.example_beta_tunnel.id
  ca_certificate_pem = var.tunnel_ca_pem

  lifecycle {
    create_before_destroy = true
  }
}
```

**4. Keep the limit in mind.** No more than two unarchived certificates can be on a tunnel at one time. That allowance is what lets an outgoing and an incoming certificate overlap during the change.

**5. Read the timestamps.** The resource reports three read-only RFC 3339 datetime strings. `created_at` gives the time the certificate was registered. `expires_at` gives the time it expires, and is `null` for a certificate that does not expire. `archived_at` gives the time it was archived, and stays null while the certificate is still in the trusted set.